**Size limits of `metadata` on Update User Profile**

The `metadata` parameter of the Claude API's beta Update User Profile endpoint, `POST /v1/user_profiles/{user_profile_id}`, carries string key-value pairs to merge into a user profile's stored metadata. It has three limits. The maximum number of keys is 16. Each key can be up to 64 characters long. Each value can be up to 512 characters long.